Tier 3, labeled "Experimental" in SEP-1730 (the Model Context Protocol SDK tiering proposal created on 2025-10-29), makes few promises to users. A Tier 3 MCP SDK has no feature completeness guarantees, no stable release requirement and no timeline commitments for updates. It may focus on specific use cases or experimental features. The tier is suitable for niche implementations, which may remain there. SEP-1730 has Final status and describes the design as accepted.